**Q: What's the API call to hook a Claude Tag Bundle up to Slack?**

Use the Attach Bundle endpoint, part of the beta Claude Tag API under your organization's resources in the Claude API:

```
POST /v1/organizations/claude_tag/bundles/{bundle_id}/targets
```

The one path parameter, `bundle_id`, is the Bundle's identifier, which starts with `capp_`. The request body names where the Bundle goes: either a Slack channel or a Slack workspace. The response is a Bundle Target, the object that records one Bundle attached to one channel or one workspace. The channel or workspace has to be set up before you call, because attaching never sets a channel up, and a Slack group direct message can't take a Bundle.